`session.thread_created` announces a new multiagent thread in Claude Managed Agents (beta). The event includes `workflow_run_id`, which holds the run's ID when the thread belongs to a workflow run. For any other thread the value is `null`. SDK languages express that empty value differently: `None` in Python, `nil` in Ruby, `Optional.empty()` in Java and `""` in Go.